Work that exists only in thinking is lost if the message gets cut off, and that risk sets the order of writing in later rounds of `/math-proof:siege`, a skill in the math-proof plugin. The judge saves the summary file, with carried-forward material plus the Standing results and Dead ends parts, before it works out The chain and the missing statement. Those three are rules (i), (ii) and (iii), and the Progress test is rule (iv). All four apply starting at round ESC_ROUND.